One undeclared key or one invalid value is enough to stop Claude Code from saving any of the plugin options you pipe in on stdin. The output then shows `Failed to save configuration:` with the reason, and the exit code is `1`. When every value matches its option's declared type, you see `Configuration saved. Restart Claude Code to apply it.` This validation belongs to `claude plugin configure` with the `--values-stdin` flag, in v2.1.285 or later.